To invite users, create workspaces or audit API keys in a Claude Console organization from Python, check the SDK version first. Releases of the `anthropic` package older than 1.1.0 have no wrapper for the Admin API (the REST endpoints under `/v1/organizations`). From `anthropic>=1.1.0` on, the wrapper is available as `client.beta.organization` on a client built with an admin credential:

```python
import anthropic

client = anthropic.Anthropic(profile="admin")
org = client.beta.organization.retrieve()
```

Anyone following the Claude Cookbook's Admin API notebook of August 26, 2026 also needs Python 3.11+.